**Q: After I give it the household, will the Claude for Financial Advisors portfolio review stop and ask whether I really want to run it?**

It is written not to. The portfolio-rebalance-review skill in Anthropic's Claude for Financial Advisors plugin treats being invoked as the go-ahead to run the review. Once Claude has the household, the skill tells it to say up front that the review can take a few minutes once portfolio data starts flowing across steps, rather than asking whether to proceed. That go-ahead covers running the review. Across the plugin, any action that writes back to an external system, such as a CRM update, still needs the advisor's explicit approval.